The **old bucket** stays in play after a workspace moves to another customer-owned bucket or leaves Enterprise Frontier Safeguards (EFS, beta), because neither move takes effect right away. Keep that bucket, and keep Anthropic's access to it. When the move is between two Amazon S3 buckets and happens in one Claude Console save or one Admin API request, new Sealed Safety Data can continue to reach the old bucket for a while. Such a move does not by itself send new data to Anthropic-managed storage.